**Which Zoom Windows SDK example fits a raw media task**

For feeding custom video into a meeting as a virtual camera, the Zoom plugin's zoom-meeting-sdk-windows skill names SendVideoRawData; the virtual mic counterpart is SendAudioRawData. Receiving goes the other way: raw video streams are covered by GetVideoRawData, raw audio streams by GetAudioRawData, and screen share content by GetShareRawData. Anyone who only needs to see the Zoom Meeting SDK for Windows join a meeting with minimal code is told to begin with SkeletonDemo.